**New to this. Where can I see which options the plugin testing command in Claude Code accepts?**

The command you mean is `claude plugin eval`, and it lists its own options when you add `--help`:

```
claude plugin eval --help
```

This is the route that the claude.com changelog gives, in the words "Run claude plugin eval --help to see the options." For context, `claude plugin eval` runs a plugin's eval suite against Claude Code and returns scored, reproducible results as JSON and an HTML report, so the help output is the place to look before your first run.